**I've been grouping our thinking-invalidation work by break pattern, but every broken conversation seems to have three or four things wrong at once. Is my grouping off?**

For that situation, yes. Several history edits landing on the same request is the usual case in a Claude API harness that grew over time. On preserved-thinking models such as Claude Fable 5.2, switch the unit of work from the pattern to the attribution line. Run `prefix_diff.py` on each conversation's first-break pair, the two requests where its thinking first stopped validating. Every line printed, such as `system[0] changed at char 78`, is a single edit with a single site in the code. Rank those lines, then fix each one in a diff of its own.